Used to having a month for European requests, a junior counsel sets aside a message from a user in Brazil who wants to see his personal data, planning to handle it later. Her assumption is off. The compliance-check skill in Anthropic's Legal Productivity Plugin says that data subject requests, meaning requests from people about their own data, need a substantive response within 15 days under LGPD, Brazil's data protection regulation. Only limited extensions are available, and no deadline for an initial acknowledgment is specified. That is half the 30 days the skill lists for GDPR and the shortest response period in its table, so she should log the 15-day deadline at intake. Because regulatory requirements change frequently, the skill says to verify them with authoritative sources.